**Q: I'm brand new to Claude Managed Agents. Of all the guided tutorials, which one should I open first?**

Start with CMA_iterate_fix_failing_tests. The launch-your-agent skill's example bank, collected on 2026-06-14, labels it "the entry point" to the guided tutorials. It puts an agent to work on a failing test suite in a do→observe→fix loop. Along the way it teaches the basics of Claude Managed Agents (CMA): agents, environments, sessions, file mounts and the streaming event loop. Like the other official cookbooks, it is a Python notebook in the `managed_agents/` folder of the anthropics/claude-cookbooks repository.